**Comparison: per-request context on 5.5 and on earlier models in commerce-agents**

The reference agents in anthropics/commerce-agents handle per-request context, such as a shopper's cart or the time, differently on a model before 5.5. The commerce-prompt-caching skill frames both cases with the same rule: the cacheable prefix of a request is `tools`, then `system`, then the messages, and each breakpoint closes a span that the following call reads back.

| | Default arrangement | A model before 5.5 |
|---|---|---|
| Where the context text goes | A system-role message in `messages` | A second system block behind the static block's cache mark |
| How long the conversation is a cache read | Every turn, earlier context messages included | Until the context text changes |
| Rounds with no rolling marker because of `tool_choice` | The capped last round | The capped last round, plus a first round forced by a grounding rule |

In the default arrangement, the message form keeps the conversation append-only. The skill warns that putting those changing bytes in the static system block or in the tool list would break the system or tool span on each request. It would also invalidate the thinking blocks that the model signed over the conversation.

The last row concerns the rolling marker, the breakpoint on the newest persisted message. The capped last round runs with `tool_choice` set to `none`. Since `tool_choice` keys the messages span, an entry written in that round, or in a forced first round on an earlier model, is one that no `auto` round reads, so the agents leave the marker off. The system and tool spans hit the cache in those rounds regardless.

The remaining differences for models before 5.5 are listed in `docs/deployment.md` under "Earlier models".